`budget_tokens`, the extended thinking parameter in the Claude API's `thinking` object, must be less than `max_tokens`. An equal or larger value returns a 400 validation error. The rule matters on models that accept this shape:

```text
thinking: {type: "enabled", budget_tokens: N}   // N < max_tokens
```

Models such as Claude Opus 5.6, Claude Opus 5 and Opus 4.7 have this form removed; they return 400 for it, and `thinking: {type: "adaptive"}` is used instead.